**Our Claude traffic goes through a gateway behind the company sign-in, and it wants short-lived tokens. Do I have to write my own refresh loop in Rust?**

You don't. The Anthropic Rust SDK (in beta) can send access tokens that you supply. Call `credentials()` on `ClientBuilder` and hand it an async function whose job is to fetch a token.

The client manages the token's life from there. It keeps the fetched token in a cache, so your function isn't needed for every request. A refresh happens in two situations: ahead of the token's expiry, and after a response with status 401. For a gateway, combine `credentials()` with `.base_url("https://gateway.example.com")` on the same builder, replacing the example address with your own.